What kind of event arrived, what text it carries, and what error message it holds: a terminal script following a Claude Managed Agents session (beta) can reduce every streamed event to those answers. Anthropic's `ant` CLI can emit them as a single JSON line per event under the keys `type`, `text` and `err`. The value of `err` is drawn from `error.message`, and `text` is read from the content entry of type `text`. These two flags on `ant beta:sessions:events stream` produce that shape:

```sh
--transform '{type,text:content.#(type=="text").text,err:error.message}' --format jsonl
```